A procurement lawyer receives a supplier's terms for an AI tool and wants to know, before the negotiation call, where they depart from what her team normally accepts.

The AI Governance plugin (`ai-governance-legal`) in Anthropic's claude-for-legal repository has a command for this. She types it followed by the vendor or the file. The plugin README's example uses a PDF:

```
/ai-governance-legal:vendor-ai-review openai-terms.pdf
```

Three things come back: a term-by-term comparison against her team's positions, proposed redlines, and gaps to escalate. The comparison reflects her team's own positions because the plugin is built around a practice profile learned from the team's AI policy, a reference impact assessment and key vendor AI agreements. The result is a draft for attorney review, so she still verifies it and decides what goes back to the supplier.